# What a long-running worker and an `--on-work` container each need

A self-hosted Claude Managed Agents environment executes tools through a worker that you run. Two Python arrangements differ in how much the program must supply.

**Long-running worker.** The program reads two variables, `ANTHROPIC_ENVIRONMENT_KEY` and `ANTHROPIC_ENVIRONMENT_ID`. The key is the `sk-ant-oat01-...` value generated on the environment's page in the Console. It appears twice below, once as the client's `auth_token` and once as the worker's `environment_key`. The class is imported with `from anthropic.lib.environments import EnvironmentWorker`, and this excerpt sits inside an `async` function:

```python
environment_key = os.environ["ANTHROPIC_ENVIRONMENT_KEY"]
environment_id = os.environ["ANTHROPIC_ENVIRONMENT_ID"]
async with AsyncAnthropic(auth_token=environment_key) as client:
    worker = EnvironmentWorker(
        client,
        environment_id=environment_id,
        environment_key=environment_key,
        workdir="/workspace",
    )
    task = asyncio.create_task(worker.run())
    loop = asyncio.get_running_loop()
    for signum in (signal.SIGINT, signal.SIGTERM):
        loop.add_signal_handler(signum, task.cancel)
    with contextlib.suppress(asyncio.CancelledError):
        await task
```

The last five lines handle shutdown. Stop this worker by cancelling its task and never by killing the process: cancellation gives it the chance to halt the in-flight work item and upload changed memory files.

**Container started by `ant beta:worker poll --on-work`.** Here the program services one work item that is already claimed, using `handle_item()`. The call needs no arguments, because missing values are read from the container's environment variables:

| Value | Fallback variable |
|---|---|
| Work ID | `ANTHROPIC_WORK_ID` |
| Environment ID | `ANTHROPIC_ENVIRONMENT_ID` |
| Session ID | `ANTHROPIC_SESSION_ID` |
| Environment key | `ANTHROPIC_ENVIRONMENT_KEY` (after the worker's own `environment_key`) |
| Per-session secret | `ANTHROPIC_WORK_SECRET` |